A Model Context Protocol (MCP) proposal carries a placeholder number until a pull request in the main MCP repository gives it a SEP number, as SEP-1850 lays out. That pull request documents the sponsoring group's decision and the consultation with affected Working Groups, and for Working Group sponsorship it links to the group's review and approval. Proposals sponsored by the Core Maintainer group are allowed to begin in the main repository from the outset. Under SEP-3398 (accepted 2026-10-14), either path needs this canonical SEP PR in place ahead of queue submission for formal review.